**Can I drive `ant beta:sessions connect` from a shell script?**

*Planned to pipe input into it from a CI job to talk to a Managed Agents session.*

That command isn't meant for it. `ant beta:sessions connect` requires an interactive terminal, the one exception being `--web`, which serves a browser viewer. Scripts should use two other `ant` CLI commands: `ant beta:sessions:events stream` to receive events and `ant beta:sessions:events send` to post them. Sending looks like this, with the session ID in `$SID`:

```sh
ant beta:sessions:events send --session-id "$SID" \
  --event '{type: user.message, content: [{type: text, text: "Summarize X"}]}'
```

Open the stream before you send, because it delivers only events emitted after it opens.